**Comparison: how parts of @Claude identity profiles behave in a session**

More than one identity profile, a named and reusable bundle of policy, can apply to a single session of @Claude, the agent that responds to `@Claude` tags in a connected chat surface. The `config-guide` skill in the claude-tag-troubleshoot plugin (GitHub repository anthropics/claude-tag-plugins) describes how the parts of a profile act on a session.

| Part | What it is | Behavior in the session |
|---|---|---|
| Network rules | Allow/deny entries for outbound access | Rules from all applicable profiles are merged into a single ordered list, and the first match wins for each request |
| GitHub repository permissions | Read, and optionally write, access to specific repositories | The effective set is the union across every applicable profile |
| Plugins | Plugins attached to the profile | They load in every session the profile applies to |
| Credentials | Secrets injected for the session's tools | They are scoped to the session and not visible in chat |

The sharpest contrast is between network rules and repository permissions. With network rules, position matters: each outbound request is decided by the earliest rule in the merged list that matches it. Repository permissions are pooled instead. Any repository that one applicable profile grants belongs to the effective set.

Credentials serve the session's tools and stay out of the chat. An API key for an MCP server is one example, and an OAuth token created by a connection is another.